**Finding the payload in content block stream events**

A numeric `index` is the field that all three content block events of a Claude Messages API stream have in common, apart from `type`. What else arrives depends on the event. The block object itself, in a `content_block` field, comes with `content_block_start`. Incremental data, in a `delta` field, comes with `content_block_delta`. An event with an index and no further payload is a `content_block_stop`.